`items.data_residency` is the nested data residency configuration of each Workspace returned by the Anthropic Terraform provider's `anthropic_workspaces` data source. It has three read-only attributes. `allowed_inference_geos` lists the permitted inference geos; the API value "unrestricted", meaning all geos are allowed, appears as the one-element list `["unrestricted"]`. `default_inference_geo` is applied when requests omit the parameter, and is "global" or "us". `workspace_geo` is the geographic region for workspace data storage, has the available value "us", and is immutable after creation.